Six months after launch, the makers of a knitting-pattern explainer create a new encryption key and want their Claude workspace to switch over. A developer proposes editing the existing key resource in Terraform so that it describes the new key instead.

The Anthropic Terraform provider doesn't allow that edit. As soon as any workspace uses an `anthropic_external_key`, the resource's `provider_config` can't be changed. Repointing the workspace isn't an option either, because a key attached to a workspace can't be detached or replaced.

The supported route to a different key is a new workspace created with that key. The team grants Anthropic access to the new key first, and then attaches it by the procedure for the platform that their provider block uses: the Claude API, Claude Platform on AWS, or Claude Models on Google Cloud (Anthropic managed).